Players of a text adventure type a command, then look at an empty box until a full paragraph of story appears at once. The game's code waits for the complete Claude API response before it displays anything.

Both conditions for considering streaming are met here: the code doesn't stream yet, and a person is watching the response arrive. Streaming delivers the output as it is produced, so the player can begin reading before the paragraph is finished. The developer should set expectations honestly when proposing it, because streaming shortens the wait people feel more than it shortens the total time. If the complete paragraph also has to finish sooner, that calls for other levers, such as a tighter output shape. Like any latency change, streaming counts as a win only after the project's eval shows quality held and a measurement on this workload shows the wait fell.